**Raising or lowering effort by one level in Claude Code**

One step up in effort level is Shift+Up in Claude Code's chat input, with Ctrl+X = and Ctrl+X Ctrl+= as alternatives. One step down is Shift+Down, or Ctrl+X -, Ctrl+X Ctrl+- or Ctrl+X Ctrl+_. Either change applies to the current session. In the `Chat` context of the keybindings file, the upward move is named `chat:increaseEffort` and the downward move `chat:decreaseEffort`.